`archived_at` is a field on the workspace object returned when you archive a Claude Platform workspace with the Anthropic Python SDK. The Admin API call, made with Admin API credentials, takes the workspace ID as a positional argument:

```python
import anthropic

client = anthropic.Anthropic()

workspace = client.organization.workspaces.archive("wrkspc_01JwQvzr7rXLA5AGx3HKfFUJ")
print(f"archived_at: {workspace.archived_at}")
```

There is no way to reverse the action. Within seconds, every Developer API key created for that workspace is archived, and keys scoped to the organization lose the ability to act in it.